**"Ignoring data handling" when building a Claude eval**

"Ignoring data handling" is the failure mode in which production traffic becomes eval input for a Claude application without anyone asking about retention or PII (personally identifiable information). Those questions are mandatory whenever the inputs come from production. Their timing is also fixed: they are asked before any data is pulled. Raising them after the input file has been committed is too late.